**Q: Code review flagged several changing values in the cached part of our Claude prompt. Some we need, some maybe not. How do I decide what to do with each?**

Three fixes exist, and each value gets one of them:

1. **Delete it** if it isn't load-bearing. A request ID that nothing uses can simply go.
2. **Make it deterministic** if only its form varies. Python's `json.dumps(d, sort_keys=True)` turns the same data into the same bytes.
3. **Relocate it** if it truly changes and is needed. Place it after the last `cache_control` breakpoint, the marker that ends the cached prefix.

All three work for one reason: Claude API prompt caching is a prefix match, and any change invalidates everything that follows it.